**I'm a junior accountant and keep mixing these up: what separates a "missing reversal" from a "stale accrual" in Anthropic's finance plugin?**

Both appear among the common errors in the plugin's journal-entry-prep skill, and both involve accruals, such as entries for goods or services received but not yet invoiced at period end. A missing reversal is an accrual entry that was not set to auto-reverse, and the result is double-counting. Stale accruals are recurring accruals that have not been updated for changed circumstances. So the first is about the reversal setting on an entry, and the second is about a repeating entry that no longer matches the situation. The skill's review checklist addresses the first directly, noting that accruals should reverse.